**When Claude Desktop applies policy keys**

Claude Desktop applies Claude Desktop policy keys such as `forceLoginOrgUUID`, `isLocalDevMcpEnabled`, `isDesktopExtensionEnabled` and `otlpContentCapture` when it starts. The policy is the set of settings that a device management tool installs on each macOS or Windows computer. Before confirming that the policy loaded, an administrator quits Claude Desktop on a managed computer and opens it again.